Continue, modify or terminate: that recommendation comes after reviewing unblinded safety and efficacy results, weighing benefit against risk and checking the stopping rules. It is made by three to seven independent experts, drawn from clinical, biostatistics and ethics backgrounds and bound by a formal charter. Unblinded data are discussed in closed sessions and blinded data in open ones, on a quarterly, semi-annual or annual schedule. This body is the DSMB (data and safety monitoring board) in Section 10.6 of the clinical-trial-protocol skill from Anthropic's anthropics/healthcare repository.